`session.status_running`, `user.message` and `user.define_outcome` reset the `done` flag, which ends the Claude Managed Agents (beta) TypeScript reference custom tool loop when true. A turn that finished earlier in the replayed history therefore does not stop the loop once one of these events follows it.

```typescript
case "session.status_running":
case "user.message":
case "user.define_outcome":
  done = false;
  break;
case "session.status_terminated":
case "session.deleted":
  calls.clear();
  break;
```

The last two events empty `calls`, the map of pending tool calls.